The **Can manage** setting in a custom role's **Security posture** row gives a member who is not an Owner three of the four abilities on claude.ai's Security posture page: seeing it, attesting, and clearing attestations. Turning the page off and on is excluded. The member also reads every comment shown to an Owner and can replace or delete comments, including ones other members saved. It applies only when the member's role type is **Custom**.